Defining the agent and the environment as files is one of the changes that came when the Claude Managed Agents self-hosted sandboxes examples moved from claude-cookbooks to claude-quickstarts. The command that creates them is `ant apply`. Five of the providers in these examples are started by a webhook, and one pair of agent and environment serves all five. That shared pair sits in the `webhook-demo/` directory.